Telling Claude Code which command to run, on which event and for which tools takes three pieces of JSON in a settings file. The command sits in an item like `{"type": "command", "command": "/path/to/validate-test-command.sh"}`, placed in an inner `"hooks"` array. Beside that array, a `"matcher"` selects the tools. These entries form an array under an event name, and the event names are keys of one top-level `"hooks"` object. That nesting is the hook configuration format.

```json
{
  "hooks": {
    "PermissionRequest": [
      {
        "matcher": "Bash(npm test*)",
        "hooks": [
          {
            "type": "command",
            "command": "/path/to/validate-test-command.sh"
          }
        ]
      }
    ]
  }
}
```